**Q: Looking at the brand voice framework in Anthropic's Marketing plugin, I can't tell what goes under Audience Awareness versus Tone Spectrum. Can you separate them?**

One describes the readers and the other describes how the voice adapts. In the Brand Voice Documentation Framework of the `brand-review` skill, Audience Awareness records who the brand is speaking to, both primary and secondary audiences. It also covers what those people care about, their level of expertise and how they expect to be addressed. Tone Spectrum describes how the voice adapts across contexts while remaining recognizably the same brand. Both are among the seven areas that the framework says a complete brand voice document should cover.